**Handing off a side job with all the context**

An hour into designing a billing module with Claude Code, Omar realizes that the changelog needs updating too. Re-explaining the design somewhere else would be tedious, and he wants to keep coding. He types:

```
/subtask update the changelog for the billing changes
```

`/subtask <task>` spawns a forked subagent, meaning a background subagent that inherits the full conversation. It works while Omar continues, and its result returns to his conversation when it finishes.

Had he wanted a separate background session holding a copy of the conversation, the command would be `/fork`. One exception changes these roles: when agent view is turned off, `/subtask` isn't available, and `/fork` spawns the forked subagent instead.